**Classic projects from the Claude Science app**

Classic projects are what projects from the standalone Claude Science app turn into once they are added to Claude, and Claude Science (beta) can be used inside them. Large projects may be split during the move. One holding more than about 2,000 files or 10 GB may arrive as several projects, each extra one carrying "(older chats)" or "(more files)" after the original name.